A `BetaManagedAgentsDeploymentRun` object, returned by the Claude API's beta Run Deployment Now endpoint, has a narrow scope. It records whether creating a session for the deployment execution succeeded or failed. It does no session lifecycle tracking, so the object returned from `POST /v1/deployments/{deployment_id}/run` should not be read as a status report on the session's later progress.